The influencer marketing dashboard that Zapier's Matt Brown built with Claude Cowork began as a fix for a reporting gap. Brown, the company's Senior Manager of Influencer Marketing, said it is now the system guiding investment decisions across the entire influencer program. In his description, it moves the team from retrospective reporting to forward-looking guidance, informing which channels to double down on, which content performs best, and where to reallocate budget.